A single request can both create a session and hand the agent its first instruction in the Claude Managed Agents beta. The instruction is written as a `user.message` event whose `content` holds a text block, such as "Review the auth module." Placing that event in the CreateSession request gets the agent loop started on creation. The field that receives it is `initial_events`.

```json
{
  "agent": "agent_abc123",
  "environment_id": "env_abc123",
  "initial_events": [
    { "type": "user.message", "content": [{ "type": "text", "text": "Review the auth module." }] }
  ]
}
```